Claude Fable 5.2 came out ahead in an evaluation of five frontier models that Netomi ran in Cortex, the interface digital teams use to set their objectives in Netomi's ADX Studio product. The account comes from Netomi Founder and CEO Puneet Mehta, who said the model led on the measures Netomi cares about most: reliability, accuracy, safety and quality. He said the work done in Cortex takes sophisticated reasoning, which is why Netomi chose Claude.